**Finding out which Claude Tag settings were changed**

A Claude Tag configuration may look different from how you remember it, and you want to learn which settings a change affected. This question comes up when troubleshooting work done with the Claude Tag API, a beta restricted to Claude Enterprise organizations. The settings that a change touched are visible in its events, so the place to check is the Claude Tag Activity Feed events.